A grant writer is scripting her Asana deadlines. Some fall on a day, one falls at an exact time, and she would like formatted descriptions on a few tasks.

The asana-api skill's reference in Anthropic's claude-tag-plugins repository gives the formats that the Asana REST API expects. `due_on` and `start_on` are dates written `YYYY-MM-DD`, while `due_at` is an ISO 8601 timestamp, which suits the deadline with an exact time. When she lists tasks, `completed_since` and `modified_since` accept ISO 8601 or the literal `now`.

Formatting depends on the field. Plain `notes` and `text` are unformatted. Rich text goes in `html_notes` on tasks and `html_text` on stories (a task's comments and activity), using Asana's HTML subset, a restricted tag set wrapped in a single `<body>…</body>`:

```json
{"data": {"html_notes": "<body>Draft the budget narrative.</body>"}}
```